So that Claude would begin from what it already knows about a person in whichever place they work with it, Anthropic gave two of its surfaces the same memory. The change was announced on August 25, 2026, in a post titled "Claude's memory works everywhere, and you decide what's in it." From that date, the memory behind a user's chats with Claude was also the memory behind Claude Cowork.